**Q: I'm new to the privacy-legal plugin from Anthropic's claude-for-legal repo, and I'm curious how the policy sweep knows what it has already read. Does it keep a date somewhere?**

It does. The sweep is the mode of the `policy-monitor` skill that scans your saved outputs for practices the privacy policy no longer reflects. Whenever it runs, it updates an entry called **Last policy sweep**, which sits under the `## Outputs` heading of the plugin's configuration file:

```
~/.claude/plugins/config/claude-for-legal/privacy-legal/CLAUDE.md
```

The next sweep reads that date when it starts and looks only at new files, meaning those added to the outputs folder since the last sweep.